**Cleared drafts in Claude Code**

Cleared drafts are unsent prompts that you removed with `Ctrl+C` in Claude Code. After you have sent a message or command, pressing `Up` steps back to such a draft, which requires Claude Code v2.1.292 or later. Claude Code keeps the ten most recent cleared drafts for the current session, together with their pasted text and images. It discards them when you exit.